**We run three linked AWS accounts. Is Cyber Verification Program access one org-wide switch?**

It's set account by account. Anthropic's Cyber Verification Program has access levels that you turn on for each linked AWS account or Google Cloud project, so each of your three accounts is handled separately.

Your organization has to be approved first. After that, open the program's page in the Verification Portal and turn the levels on under **Access on linked accounts**. The portal can ask for billing details before it continues, and a change can take some time to reach the account.

If you use Enterprise Frontier Safeguards, read the steps for that combination first, because some platforms need different ones.